**Q: When an agent running on Claude Managed Agents does something odd, can I look at its tool calls right in the Claude Console? A coworker said so.**

Your coworker is right. For Claude Managed Agents, Anthropic built three things directly into the Claude Console: session tracing, integration analytics and troubleshooting guidance. Anthropic says these let a developer inspect every tool call, every decision and every failure mode. End-to-end tracing is one of the items Anthropic names as infrastructure that teams previously had to build before shipping a production agent, and with Managed Agents session tracing is already in the Console.